**Decision guide: does the Appwrite plugin cover your Claude Code task?**

A developer who uses both Appwrite and Claude Code can check a task against the Appwrite plugin, which appears in the Claude plugin marketplace on claude.com. The marketplace listing presents the plugin as a set of Appwrite tools for Claude Code, and the questions below follow the components that it names.

*Are you working with an Appwrite SDK?* An SDK is a software development kit, and SDK skills are the first item that the listing names among the plugin's contents.

*Do you want an Appwrite MCP server?* MCP is the Model Context Protocol. The plugin's listing says that it includes Appwrite MCP servers, and the hosted Appwrite MCP server is the one that the listing identifies by name.

*Is the job a deployment?* Deployment commands are part of the plugin as well, so this need is covered by the same marketplace entry as the skills and the servers.

*Is Claude Code your tool?* Both descriptions on the listing begin with the words "Appwrite tools for Claude Code", which makes Claude Code the product that the skills, servers and commands are offered for.

Anyone who wants to inspect the plugin before installing it can follow the "View source" link on its page at `https://claude.com/marketplace/plugins/appwrite`.